**Q: Does anyone have a full sample prompt for pulling title, author and topics from an article with a `to_json` tool? I'm using Claude on Amazon Bedrock.**

The Claude Academy course "Claude with Amazon Bedrock" has one. It pairs with `to_json`, a generic tool whose schema accepts any object structure:

```
Analyze the article below and extract key data. Then call the to_json tool.

<article_text>
{result["text"]}
</article_text>

When you call to_json, pass in the following structure:
{{
    "title": str # title of the article,
    "author": str # author of the article,
    "topics": List[str] # List of topics mentioned in the article
}}
```

The prompt has three parts. The opening line states the task and names the tool. The article is inserted as `{result["text"]}` inside `<article_text>` tags. The ending lists the structure to pass in, with each field on its own line.